Every month, a grant-finding service for nonprofits has Claude search for funders, open their pages and crunch award figures. Its developer runs thousands of one-at-a-time calls through a home-made thread pool, believing that bulk submission handles plain text prompts only.

The thread pool can go. The Message Batches API, which processes Messages requests asynchronously at 50 percent lower cost, accepts requests that use server tools. All of them work there: web search, web fetch, code execution, MCP connectors, advisor and tool search. The batch worker runs the same server-side agentic loop as the synchronous Messages API, so the tool use happens on the server in both cases.

The developer submits the tool-using requests as a batch and retrieves results when processing has ended. A result with `stop_reason: "pause_turn"` marks a turn that did not complete and can be continued.